# Content moderation with Claude: compiling a policy into rules

Content moderation is the practice of checking content against a written policy before it goes out and then choosing an outcome: publish it, reject it, or send it to a human reviewer. The content might be user comments, seller listings, ad creatives or marketing campaigns. A policy, legal or brand team writes the policy in plain English, and content arrives faster than any review team can read it. People write policy as prose, but enforcement has to be consistent, cheap and auditable.

The Claude Cookbook guide "Content policy enforcement with Claude", published on August 13, 2026, addresses this tension with a Python pipeline. The written policy is compiled into deterministic JSON rules. Typed fields are extracted from each item's text and images. A rule engine that never calls a model then produces verdicts that can be audited.

Claude runs in exactly two places in this design. As the *compiler*, it translates policy clauses into rules. As the *extractor*, it turns a piece of content into field values. It never decides the verdict. Rules engines have always been trustworthy at deciding, but they could not read a policy the way a policy specialist does or look at content the way a reviewer does. Claude supplies those two reading abilities, and the engine keeps the decision.

The worked example is ad-creative clearance for Northwind, a fictional media network. Two further domains, marketplace listings and community content, run on the same code. Every company, brand, policy and creative image in the notebook is synthetic. The rules illustrate the pattern and do not represent real advertising or moderation requirements, so they must not be used as compliance guidance.